**`agent.mcp_tool_result` event (Managed Agents, Amazon Bedrock, beta)**

`agent.mcp_tool_result` holds the result of an MCP (Model Context Protocol) tool execution in a Managed Agents session on Amazon Bedrock. Its `content` array contains text, image, document or search result blocks returned by the tool. The boolean `is_error` says whether the execution resulted in an error. `mcp_tool_use_id` is the id of the `agent.mcp_tool_use` event that the result corresponds to. `processed_at` is null while the result is queued.